A colleague pasted a snippet into chat that defines a Claude agent for a theater's rehearsal-calendar tool, but the top of the Rust file was cut off. The snippet mentions agent parameters, a toolset, a permission policy and two web tool configs, and the developer who received it has to rebuild the imports.

One `use` block covers them all. For Claude Managed Agents (beta), the Rust SDK keeps types in the module of their resource, so the types for `client.beta().agents()` come from `anthropic::types::beta::agents`:

```rust
use anthropic::types::beta::agents::{
    AgentCreateParams, BetaManagedAgentsAgentToolset20260401Params,
    BetaManagedAgentsAgentToolsetDefaultConfigParams, BetaManagedAgentsPermissionPolicy,
    BetaManagedAgentsWebFetchToolConfigParams, BetaManagedAgentsWebSearchToolConfigParams,
};
```

`AgentCreateParams` describes the agent, and the toolset type is what gets attached to it. The default-config type carries a permission policy, while the last two types configure web fetch and web search. Environment types such as `EnvironmentCreateParams` are elsewhere, in `anthropic::types::beta::environments`.